Haruto, a graduate student in Osaka on a Pro plan, wants each brainstorming session to start fresh, without ideas pulled in from conversations he had weeks ago. He hunts for a switch specific to Claude Duet, the research preview of Claude that works in connected apps and can search earlier chats for context. The control he needs is shared: Claude Duet's past-chat search relies on the same **Search and reference chats** setting that Claude uses.

To stop the searching, he opens **Settings > Your Claude** and turns off **Search and reference chats**. If his Settings still use the older layout, the toggle is under **Settings > Memory**. While the setting stays on, Claude Duet can search his Claude Duet chats and his Claude chats outside of projects.